# Authenticating to the Federation Rule Workspace Endpoints in the Claude API

Among the beta organization endpoints of the Claude API is a small group that deals with the workspaces of a federation rule. It has three operations, named Add Federation Rule Workspace, List Federation Rule Workspaces and Remove Federation Rule Workspace. All three share one credential requirement.

## The required credential

Each call needs an OAuth access token that carries the `org:admin` scope. There are two ways to obtain such a token. The first is to log in with the `ant` command and request the scope:

```
ant auth login --scope org:admin
```

The second is a workload identity federation rule. Workload identity federation is abbreviated WIF, and the related guide in the Claude API documentation is titled "Manage WIF with the Admin API."

Admin API keys are not accepted by any of the three endpoints. An administrator who holds only an Admin API key has to get an `org:admin` OAuth token by one of the two routes above before making these calls.

## The add operation as an illustration

Add Federation Rule Workspace uses the POST method, and its path identifies the rule through the `federation_rule_id` parameter:

```
POST /v1/organizations/federation_rules/{federation_rule_id}/workspaces
```

The general rule applies to this request without change. It must be authorized with an OAuth access token that has the `org:admin` scope, whether that token came from the `ant` login or from a WIF rule, and an Admin API key cannot stand in for it.